**After a user leaves my Zoom Video SDK session on iOS and comes back, my callbacks fire twice. What cleanup am I missing?**

Check whether the old listeners are being removed. The Video SDK iOS preflight runbook in the partner-built Zoom plugin, part of Anthropic's knowledge-work-plugins repository, advises removing listeners specifically to avoid duplicate callbacks on rejoin. Its cleanup and upgrade check has two other items. The app should leave or end the session and release its helper and client resources. And before any deployment update, the team should re-check SDK version compatibility.